**No new purchase for scientific work in Claude**

Enterprise organizations keep their current usage and spend settings, and billing continues the same way. Team organizations keep their extra usage settings, and members draw on the limits that cover the rest of Claude. Subscribers on Pro, Max, and Ultra likewise share one set of limits across Claude, with usage credits behaving unchanged. That is the billing picture for Claude Science (beta) now that it runs inside Claude instead of the standalone app: it still comes with the plan and needs no extra purchase.